**Q: Say a deployment is paused with `mcp_egress_blocked_error`. Does the Anthropic Terraform provider document a message or detail field inside that error that I could print?**

It documents none. In the schema documentation for the `anthropic_beta_deployments` data source, the error types under `items.paused_reason.error.error` (the failed run's error for a paused deployment) get nested schema headings with no attributes listed beneath them. That holds for `mcp_egress_blocked_error`, and equally for others such as `agent_archived_error` and `unknown_error`. As documented, the information is in the attribute's name, which identifies the type of error. The provider is in public beta, so breaking changes may come as development continues.